An office IT helpdesk agent checks printers and accounts through tools. Its code prints the first piece of each Claude Sonnet 5.5 response and discards anything else that isn't plain text or a tool call. Employees sometimes see a blank reply.

Claude API responses should be read by block type, because the first content block may be a `thinking` block. With adaptive thinking, its `thinking` field is empty under the default `display: "omitted"`. With `thinking: {"type": "between_tools"}`, the setting without up-front thinking, it can be a progress update.

Discarding those blocks is the second mistake. Under `between_tools`, notes that Claude Sonnet 5.5 writes between tool calls arrive as `thinking` blocks when they run longer than a sentence or two, each carrying a summary. Pass them back unchanged with the rest of the assistant turn. A returned block gives the model the full note it wrote, not the summary.